# Design note: choosing a transition with a Claude Code artifact

**Problem.** Our team keeps debating a panel transition in words such as "snappier" and "softer", and we also have several candidate layouts for the panel.

**Approach.** We will ask Claude Code for an artifact, the interactive page it publishes from a session to claude.ai on Pro, Max, Ultra, Team, and Enterprise plans. An artifact is an ordinary web page in what it can contain: whatever HTML, CSS, and inline JavaScript can express is possible, and that covers both layouts and animation previews.

**Layouts.** Several variants go on one page so that we judge them against each other. The same technique will serve later for copy, API shapes, or implementation plans.

**Motion.** Controls get bound to the values we are adjusting. Sliders, toggles, and input fields are all options, and sliders suit this case:

```text
Build an artifact with sliders for the easing curve, duration, and delay so I can try values on this transition. Show the animation live as I move them.
```

Moving a slider lets us try a value directly, with no need to describe it.

**Taking results away.** The page will keep a table of the values we tried. An artifact can offer viewers a file it generates, such as a CSV of a table or a PNG of a chart, through a control that uses the downloads capability claude.ai provides. The prompt names the control and the format:

```text
Add a button that downloads this table as a CSV file.
```

Claude declares the downloads capability when it publishes the page.